Cache diagnostics is the Claude API feature for explaining lost prompt cache hits. It shows what changed when cache reads drop and no cause is visible. This is useful because several things can restart the cache, including a change to the model, the tools or a request setting, or an edit to content already sent.